Four reads for every create is the ratio built into one pair of Claude Platform limits. An organization can retrieve, list, or stream up to 1,200 times per minute, while calls that create things like agents, sessions, and environments stop at 300 per minute. The numbers are enforced per organization and stand apart from the Messages API rate limits. They are the read and create endpoint limits of Claude Managed Agents.